**Organization-wide skill management in Claude**

Organization-wide skill management is a Claude feature for Team and Enterprise plans. It lets an organization owner provision skills centrally, so that approved workflows and capabilities reach everyone in the organization from one place. Owners manage it in Organization settings > Plugins & skills, at claude.ai/admin-settings/skills.